# How to read a computer toolset `tool_use` block from the Claude API

Calls to the computer toolset are represented as tool use blocks, which the Claude API beta Messages reference defines per tool. Examples are `BetaComputerScrollToolUseBlock`, `BetaComputerWaitToolUseBlock`, `BetaComputerScreenshotToolUseBlock` and `BetaComputerZoomToolUseBlock`. They share one layout and can be read in the same order.

```json
{
  "type": "tool_use",
  "id": "example_7",
  "name": "wait",
  "toolset_name": "computer",
  "input": { "duration": 10 }
}
```

1. **Confirm the kind of block.** `type` is `"tool_use"` and `toolset_name` is `"computer"`.
2. **Note the `id`.** It is a string. An optional `caller` field may also be present.
3. **Read `name`.** It gives the member tool, such as "scroll", "wait", "screenshot" or "zoom", and it determines the shape of `input`.
4. **Interpret `input` for that tool.**
   - For `wait` (`BetaComputerWaitInput`), `duration` is the number of seconds to wait, capped at 300. The block above asks for ten seconds.
   - For `type` (`BetaComputerTypeInput`), `text` is the string to type on the keyboard.
   - For `zoom` (`BetaComputerZoomInput`), `region` is an array of exactly 4 numbers, (x0, y0, x1, y1), marking the rectangle to capture. Treat them as positions in the full-screenshot space, because they are not physical display pixels.
5. **Use the same name to find the tool's configuration.** `BetaComputerToolsetConfigs`, the per-member configuration for `computer_toolset_20260801`, has one optional field per member tool. Each field is keyed by the name that appears in that member's `tool_use` blocks, so the block above corresponds to the key `wait`.